**`"budget": null` on a deployment**

Sending `"budget": null` to a Claude Managed Agents (beta) deployment clears its spend cap, and a new cap can be set on the deployment later. Sessions differ here: once a session's budget is removed, that session can never be given another. The null value is written as follows:

| Language or tool | Form |
| --- | --- |
| Python | `budget=None` |
| TypeScript | `budget: null` |
| Ruby | `budget: nil` |
| Java | `.budget(Optional.empty())` |
| C# | `Budget = null` |
| CLI | `--budget null` |